A community radio station's TypeScript job copies the evening schedule from the web into a desktop playout program, and the developer wants both sessions closed however the run ends. The SDK's browser and computer toolsets (beta) each have `close()`, which belongs in `finally`. `MyBrowser` and `MyDesktop` are your driver classes, `urlPolicy` checks `navigate` calls, and `confirm` approves or refuses desktop calls.

```typescript
const browser = new MyBrowser(backend, { urlPolicy });
const desktop = new MyDesktop(display, { confirm });
try {
  const runner = client.beta.messages.toolRunner({
    model: "claude-opus-5-6",
    max_tokens: 1024,
    tools: [browser, desktop],
    messages: [{ role: "user", content: "Copy tonight's schedule into the playout program." }],
    stream: true,
    runToolsEagerly: true
  });
  for await (const stream of runner) {
    console.log(await stream.finalMessage());
  }
} finally {
  await Promise.all([browser.close(), desktop.close()]);
}
```

The tool runner drives the loop with Claude Opus 5.6, `finalMessage()` gives each response, and `runToolsEagerly` lets a call start before the response ends.